`max_tokens` (`maxTokens` in Java and PHP, `MaxTokens` in C# and Go) covers thinking as well as the visible answer on Claude Sonnet 5.6. Thinking is billed as output and uses up part of the limit. If it consumes the whole allowance, the Messages API response ends with `stop_reason: "max_tokens"` and may contain no text. Check the stop reason before using the reply, for example in Python:

```python
print(f"Stop reason: {response.stop_reason}")
```